The Cobrowse SDK JWT authentication guide in the partner-built Zoom plugin for Claude addresses token lifetime in one line: "Issue short-lived tokens." The tokens in question are the JWTs that a server generates for Zoom Cobrowse from the SDK key and SDK secret. The guide sits in the plugin's cobrowse-sdk skill within Anthropic's knowledge-work-plugins GitHub repository.